**Who actually maintains the `ant` CLI, and how do they feel about outsiders poking at it for bugs?**

Anthropic maintains it. `ant` is the official command-line tool for the Claude Platform, and it lives in the anthropics/anthropic-cli repository on GitHub. That repository's security policy, the file SECURITY.md, names Anthropic as the maintainer of the software. The policy also states that the security of Anthropic's systems and user data is Anthropic's top priority.

On outside research, the policy says: "We appreciate the work of security researchers acting in good faith in identifying and reporting potential vulnerabilities." The appreciation is addressed to researchers who work in good faith and who report what they find.